A support engineer, Anika, gets a customer question about how logins work. She is sure a colleague documented it internally, but she does not remember the page title or where it was filed.

The Atlassian MCP plugin, which connects Claude Code to Atlassian Cloud products including Jira, Confluence and Compass, has a skill for looking things up in an organization's own material:

```
/search-company-knowledge
```

The skill queries internal documentation, which is the kind of content Anika needs. With her Atlassian Cloud account connected, she can turn to this skill, and the plugin respects her existing Jira and Confluence permissions. A natural language request is another route; the plugin's Claude marketplace listing shows "Search our Confluence for documentation about the authentication system" as an example prompt.